Checking that a fresh C# project can reach the Claude API needs only one user message and one printed result. For a non-beta request, the text goes in the `Content` of a `UserMessageParam`, and that message joins a model ID and a token limit inside `MessageCreateParams`. Both types come from `Anthropic.Models.Messages`. The Anthropic C# SDK method that is awaited to send them is `client.Messages.Create`.

```csharp
using System;
using Anthropic;
using Anthropic.Models.Messages;

AnthropicClient client = new();

var message = await client.Messages.Create(new MessageCreateParams
{
    Model = "claude-opus-5-6",
    MaxTokens = 1024,
    Messages = [ new UserMessageParam { Content = "Hello, Claude" } ],
});

Console.WriteLine(message);
```